**Each recipient connects a plugin's connectors separately**

Anyone who receives a Claude plugin containing connectors from a colleague has to add or connect those connectors with their own account. The colleague having already signed in doesn't carry over. For example, if an author gives the plugin to three teammates, all three set up the connectors individually. The reason is that **Share**, on Team and Enterprise plans, leaves out the sharer's connector sign-ins.